An online travel agency runs its booking assistant on the Claude API with an API key from Claude Console. A developer wants to review what customers typed, so she queries the Compliance API's Activity Feed, the log of who did what and when. She finds administrative events and no conversation text.

Nothing is misconfigured. The Activity Feed records resource events, such as authentication and administrative actions, and it never holds prompt or response text. Claude Console workloads, and Claude API workloads authenticated with an API key, expose no message content through the Compliance API. The one exception is flagged messages, which the Safety Cases API returns.

The chat, message, and file endpoints that do return message bodies serve Claude Enterprise content only, so they won't reach the booking assistant's conversations. For this workload she can use the feed to track administrative and resource events.